**I only added the word "Please" to the front of my prompt, and now Claude on Bedrock seems to ignore the cache. Surely it can tell the two prompts are basically the same?**

Prompt caching doesn't match on similarity. Claude on Amazon Bedrock uses the cache only when the content before the cache point (the `cachePoint` part marking the end of the cached content) is completely identical to what the earlier request sent. A prompt that now opens with "Please" no longer matches the stored work, so Claude processes everything from scratch.

Keep the content ahead of the cache point fixed from one request to the next. If some wording has to vary, move it after the cache point, where content isn't cached and can differ between requests.